**`listSessions()` and `getSessionMessages()`**

`listSessions()` and `getSessionMessages()` are functions in the TypeScript Claude Agent SDK for enumerating the sessions stored on disk and reading their messages. The Python SDK offers the same pair as `list_sessions()` and `get_session_messages()`. A session here is the saved conversation history of an agent run. These functions are the building blocks for custom session pickers, cleanup logic and transcript viewers.